Revert rates (how often merged changes are undone) and incident rates act as the guardrail when a team measures how much time humans spend on code review. Pairing the review-time measurement with those two rates is one of the things Anthropic said attendees would learn on November 18, 2026, in its webinar titled "How the Claude Code team does code review."